During a routine deploy, a slide-deck generator's container was restarted halfway through renewing a customer's Claude tokens. The new container found the old refresh token in storage with no sign that it had gone out. Under Linked billing (Claude Platform OAuth, a beta service), sending an already replaced token more than 30 seconds later ends the customer's link.

Anthropic's Python refresh sample writes a marker before the token leaves the process. It saves the stored record with `on_hold=True` and `hold_reason="lost"`, and only then sends the request:

```python
from dataclasses import replace

held = replace(tokens, on_hold=True, hold_reason="lost")
save_tokens(connection_id, held)  # your secret store write
# only now POST the refresh request
```

If the process stops mid-refresh, the hold remains in the store. Any later call to the sample's `refresh_connection()` sees `on_hold` and raises `RefreshOnHoldError` without sending the token, so a crash can't cause a second send. A successful refresh saves a new record that has no hold.